**Q: Is there a flag or setting I have to flip before Claude will accept PDFs? And should I recheck if I change models?**

There is nothing to switch on. PDF support, which lets you ask Claude about the text, pictures, charts and tables in a PDF, is always on in the Messages API and always on in Managed Agents. It is also available on every Claude model, so changing models doesn't remove it. The thing to check is the platform, since some limit how the file is supplied. Amazon Bedrock, Amazon Bedrock (bedrock-runtime) and Claude Models on Google Cloud (Google managed) take base64 sources only. On Microsoft Foundry, `file_id` sources require a Hosted on Anthropic deployment.